**Assumptions to retire after Claude Code 2.1.345**

Each statement below stopped being true with the release of December 10, 2026.

**"Sandboxed Bash commands skip auto mode's check."**
Auto mode began to check them like any other command. Having `sandbox.autoAllowBashIfSandboxed` on no longer approved them there. An ask rule written for all of `Bash` also started to ask for sandboxed commands.

**"Any hook can approve an action in auto mode."**
The origin of the hook became the deciding factor:

| Hook comes from | Approval in auto mode |
|---|---|
| Your settings | Can still approve |
| A plugin | Can still approve |
| A skill, command or agent | Ignored |

**"Claude asks every time, even for something I told it to remember."**
Auto memory was changed so that Claude could again act on a remembered go-ahead. The example given was "always push after you commit". The condition is that you asked Claude to remember the go-ahead; in that case it could proceed without asking each time.

**"Claude suggests plan mode even when the approach is clear."**
Claude was changed to suggest plan mode only when the right approach was unclear. Whether to bring in the Explore and Plan agents also became Claude's decision.

The first two items can produce more checks or prompts in auto mode than a team saw before updating. The last two can produce fewer interruptions.